Two roommates in their first year of law school study in opposite ways. Lena wants hard questions thrown at her, while Josh needs a rule laid out before anyone quizzes him. Both use Anthropic's law-student plugin.

Part 2 of its setup interview, `/law-student:cold-start-interview`, sorts this out. It is titled "How you learn", takes about two minutes, and the skill labels it "the key question". Each student picks a default:

- **Drill-me:** Claude asks, the student answers, and Claude pushes back without giving the answer. The skill describes it as "Socratic, but I'm on your side."
- **Explain-to-me:** Claude explains clearly first and then asks questions to check understanding, with less pressure and more scaffolding.

Lena chooses drill-me and Josh chooses explain-to-me. Neither is locked in, because the default can be overridden per session, though the skill notes that the default matters.